A file named on the pattern `[Company]_Q[X]_[Year]_Earnings_Update.docx` holds the finished earnings update, a DOCX report of 8-12 pages. The delivery also includes 8-12 embedded charts, updated estimates compared old against new, and a complete sources section whose links are clickable. An updated financial model in XLS format may be added but is optional. This list of deliverables closes the summary template in the best-practices reference of the earnings-analysis skill, within the earnings-reviewer plugin of Anthropic's anthropics/financial-services GitHub repository.